Someone who wants to search their firm's companies, deals, documents, people, activities, lists and workflows from inside Claude can do so with Metal. Its entry in the Claude marketplace on claude.com names those seven record types as what it searches, and it sums up its purpose in the tagline "Access your deal intelligence".